`claude plugin validate` is the shell command that shows what a Claude Code mod is able to do without running it. A mod is a plugin that runs code inside Claude Code, and the command takes the plugin's directory:

```bash
claude plugin validate ./some-mod
```

Two kinds of output line describe the mod's code. The `hooks:` lines list the events the mod receives, and the `calls:` lines list the methods of the mods API that its code calls.